A plugin marketplace can declare a command that Claude Code runs on the user's machine to install a plugin; this is the `command` plugin source. Organizations on Claude Code v2.1.229 or later can block it from managed settings:

```json
{
  "disableCommandPluginSources": true
}
```

The declared command then never runs, command-sourced plugins are neither installed nor updated, and those already installed no longer load in terminal sessions. Setting `disableCommandPluginSources` to `false` permits them explicitly, while omitting it defers to `allowManagedHooksOnly`.